**Epics in the Canopy build plan**

An epic, in the Canopy build plan of Anthropic's archived riv2025-long-horizon-coding-agent-demo repository, is a special issue type that other issues are linked to, either from the issue detail or in bulk. Its progress is calculated from its child issues. Epics appear on a timeline in the roadmap view of Canopy, a JIRA-like project management app. Each one has a color for visual identification and a summary panel showing aggregate stats.